**Saying that time matters and showing the clock**

Two prompt changes on Claude Platform address speed directly: stating to the model that time matters, and displaying the elapsed time. Their target is the typical task as well as the slow tail. Anthropic publishes a recipe, a placement and a measured effect for them, but those figures apply only to the placement that was measured. An application that positions the text differently should time the change itself and check the eval, since pressure to finish can cost quality.